**How can I tell the OneLogin setup for Claude actually worked?**

Ask a test user to complete a single sign-on (SSO) login, and confirm that they arrive in your organization's workspace in Claude. That check applies to every OneLogin setup, whether you have a Team plan, an Enterprise plan, or a Console organization with a parent organization. A second check applies if you enabled SCIM provisioning, which lets OneLogin create users in Claude and exists only on Enterprise plans and eligible Console organizations. In that case, open the OneLogin provisioning activity log and confirm that people were created in Claude.